**I was told Claude Tag can't write project digests unless we hook up Jira first. We haven't connected any tracker. Are we stuck?**

You aren't stuck. An issue-tracking connection, such as Linear, Jira, or Asana, is optional for project tracking with Claude Tag in Slack. Without one, Claude still writes digests, but it draws them from channel history only, so they reflect what people have posted in the channel. Once a tracker is connected, the digests also include tracker state. To see whether your channel already has one, ask `@Claude what can you access from this channel?`. An admin can add the connection if it is missing and you want tracker state included.